**`betas` in the Python SDK**

`betas` is the list argument of `client.beta.messages.create` in which a Python application names the beta features it wants. For the MCP connector, which links the Messages API to remote Model Context Protocol servers, the list holds one `mcp-client` name. Over raw HTTP the same name goes in the `anthropic-beta` header, separated by commas from betas for other features.

```python
import anthropic

client = anthropic.Anthropic()

response = client.beta.messages.create(
    model="claude-opus-5-6",
    max_tokens=1024,
    betas=["mcp-client-2026-09-15"],
    mcp_servers=[
        {
            "type": "url",
            "url": "https://example-server.modelcontextprotocol.io/sse",
            "name": "example-mcp",
            "authorization_token": "YOUR_TOKEN",
        }
    ],
    tools=[{"type": "mcp_toolset", "mcp_server_name": "example-mcp"}],
    messages=[{"role": "user", "content": "List your tools."}],
)
```